Two buttons appear in the mock-up for a smart-contract review tool: "quick answer, no reasoning" and "deep reasoning". The developer, whose organization is verified for Claude Mythos 5.1, looks for an off switch to wire to the first one.

Claude Mythos 5.1 has no such state. It uses adaptive thinking, in which the model itself decides how much to think, and on this model adaptive thinking is always on. What the developer can steer is the effort parameter, which guides that decision.

When a request on the Claude API leaves effort unset, Claude Mythos 5.1 uses `high`. The mock-up is better redrawn as a choice of effort, with `high` shown as the starting value, than as an on/off toggle for thinking.